**Retrieve a Credential URL on Claude Platform on AWS (beta)**

On Claude Platform on AWS, Retrieve a Credential fetches one credential from a vault at a host that includes the AWS region. The path after the host is the same as on the Claude API, ending in the vault ID and credential ID:

```
https://aws-external-anthropic.$AWS_REGION.api.aws/v1/vaults/$VAULT_ID/credentials/$CREDENTIAL_ID
```

The request sends the headers `anthropic-version: 2026-10-21` and `anthropic-beta: managed-agents-2026-04-01`.